`/full-funnel` is a command in the Windsor.ai for CRM & Pipeline plugin for Claude that shows the funnel from ad impressions to won deals. The funnel has six steps: impressions, clicks, GA4 (Google Analytics 4) sessions, leads, deals and won deals. The rate between each step is shown as well.

```
/full-funnel
```